`context_management` is the request parameter that, together with a beta flag, enables compaction, the Claude API's beta server-side summarization of earlier conversation context. In the Python SDK both go on a beta-namespace call:

```python
response = client.beta.messages.create(
    betas=["compact-2026-01-12"],
    model="claude-opus-5-6",
    max_tokens=16000,
    messages=messages,
    context_management={"edits": [{"type": "compact_20260112"}]},
)
```

The spellings differ. The beta name `compact-2026-01-12` uses hyphens throughout, whereas the edit type `compact_20260112` has an underscore followed by an unbroken date. Compaction runs on Fable / Mythos 5/5.1/5.2, Opus 4.6+ and Sonnet 4.6+.